**Claude Opus 4.1 retirement**

Claude Opus 4.1, whose model ID is `claude-opus-4-1-20250805`, was retired on August 5, 2026. Every Claude API request to this model now returns an error. Anthropic recommends upgrading to Claude Opus 5. Researchers who still need Claude Opus 4.1 can request ongoing access through the External Researcher Access Program.